The coverage of API tracing, Claude's OpenTelemetry tracing on the API side, extends to any client that sends requests, and that includes the OpenAI SDK. SDK tracing has a smaller reach: it covers only clients that use the Anthropic SDK. As a result, an application that talks to Claude through the OpenAI SDK, or through some other client that is not the Anthropic SDK, has to rely on API tracing to get OpenTelemetry traces of its requests.